Forty test cases have piled up in a data engineer's Claude Code plugin, and every run is a real model call on his account. After a small change to a SQL skill he wants to rerun only the related cases, so he has been moving folders out of `evals/` by hand.

Two `prompt.md` frontmatter fields let `claude plugin eval` (Claude Code v2.1.269 or later) do the selecting. `name` defaults to the case's directory name. Globs passed to `--case` match it, and the report keys on it. `tags`, which defaults to `[]`, holds labels for `--tag` filtering.

```markdown
---
name: sql-window-functions
tags: [sql, smoke]
---
Write a query that ranks customers by monthly spend.
```

A case runs if any one of its tags matches, so filtering on either `sql` or `smoke` picks up this case.